# The description line: what Claude sees before a Skill is used

Installing a custom Agent Skill looks different from one product to the next. In Claude Code, you place a directory containing `SKILL.md` in `~/.claude/skills/` for personal use or `.claude/skills/` for a project. On claude.ai, you upload a zip file, which requires code execution to be enabled on a Pro, Max, Ultra, Team or Enterprise plan. Once a Skill is available, the text that represents it is the `name` and `description` from the YAML frontmatter of `SKILL.md`.

At startup, those two fields form a short snippet appended after the agent's core system prompt. Nothing else from the Skill occupies the context window until it is triggered. A custom Skill called `pdf-processing` (not the pre-built `pdf` Skill) contributes this snippet:

```text
pdf-processing - Extract text and tables from PDF files, fill forms, merge documents. Use when working with PDF files or when the user mentions PDFs, forms, or document extraction.
```

The first sentence states three abilities. The second states when to use them. A description must cover both what the Skill does and when Claude should use it.

The remaining stages build on that snippet. With a model that supports Skills, such as `claude-opus-5-5`, they run as follows:

1. The user sends a request that matches the description.
2. Claude runs `cat pdf-processing/SKILL.md` in bash, which loads the instructions into context.
3. Claude judges whether any file that `SKILL.md` references is needed.
4. Claude completes the task using the instructions.